An artboard, in the `k12-lesson-plan-creation` skill's `rendering/claude-artifact.md` (Anthropic's anthropics/k12-teacher-skills repository), is one printed page on a lesson's Design canvas. Each is a fixed US-Letter artboard of 816 × 1056, one per sheet of paper, laid out left to right in reading order. Claude names each for its document and page number, like `student_materials-p1` and `student_materials-p2`, and uses the plain name as its title. Student pages and the observation template are always fixed pages, never tall or flowing ones.